A developer on a logistics dashboard has several Claude credentials lying around: a value passed in code, some environment variables, and a saved profile on her laptop. She wants to predict which one the Anthropic SDK will use when it calls the Claude API.

The SDK checks five tiers in a fixed order and stops at the first source that yields a credential:

1. Constructor arguments passed when the client is created.
2. `ANTHROPIC_API_KEY` or `ANTHROPIC_AUTH_TOKEN`.
3. An explicit `ANTHROPIC_PROFILE`.
4. The environment variables for Workload Identity Federation, the feature that exchanges an identity provider's signed JWT for a short-lived Anthropic token.
5. The implicit active profile.

If her code passes credentials to the constructor, those win over everything else. If she builds the client with no arguments and only the federation variables are set, federation beats the implicit active profile, but setting `ANTHROPIC_PROFILE` explicitly would outrank federation.